**Q: A colleague told me Foundry supports mid-chat system messages on Claude Opus 5.6, so I figured our Azure-hosted setup is covered too. Foundry is Foundry, right?**

The hosting option changes the answer. Mid-conversation system messages are `role: "system"` entries placed within the Messages API's `messages` array. On Microsoft Foundry (hosted on Azure), six models support them: Claude Opus 5.5, Claude Opus 5, Claude Opus 4.8, Claude Sonnet 5.6, Claude Sonnet 5.5 and Claude Haiku 5.5.

Your colleague's statement fits Microsoft Foundry (hosted on Anthropic), whose longer list adds Claude Opus 5.6 along with the Claude Fable and Claude Mythos models. On the Azure-hosted option, choose one of the six, or keep your instructions in the top-level `system` field.